A value like `rbac_group_abc123` is a tagged ID for a group in the Claude API. To fetch that group's details, you write the ID directly into the URL of the Get Compliance Group request, after `/v1/compliance/groups/`. The slot it fills is the string path parameter called `group_id`, and the route `GET /v1/compliance/groups/{group_id}` has no other path parameter to fill in.